A legal operations manager at an energy company is gathering two old deal documents for her lawyers' setup session. She wants to know what will be pulled from each, so she can pick good examples.

The cold-start-interview skill of the corporate-legal plugin, in Anthropic's claude-for-legal repository, gives Claude a specific list for each document in its M&A module. From the standard diligence request list, Claude is to extract the category structure, materiality thresholds if they are stated, and standard carve-outs. From the prior issues memo, which must come from a closed deal, it is to extract section structure, severity scheme, finding format, depth, and who the memo is addressed to.

These details matter because the /diligence-issue-extraction skill reuses the memo's structure, severity scheme and finding template on later deals. A request list that states its thresholds supplies them directly.